**Checking how far the silence spreads**

A sales rep tells Ingrid, the company's Slack administrator, that Claude has stopped answering. Ingrid opens the admin settings and starts reviewing them one by one.

With Claude Tag, the Claude app in Slack, the faster first step is to see how wide the silence is. When nothing responds across a whole workspace or channel, the cause usually comes down to the app's authorization or configuration. When Claude is silent in one thread but answers everywhere else, a setting isn't the cause: either the thread is muted, or Claude's session for that thread is stuck.

Ingrid finds Claude replying normally in other channels and threads, so she leaves the settings alone. She looks in the rep's thread for a notice beginning `:mute: Claude is muted in this thread`.